After opting in to share voice data with Anthropic from Claude for iOS or Android (Free, Pro, Max, or Ultra plan), a person can either decide conversation by conversation or let eligible conversations be shared automatically. A card that sometimes follows a conversation offers "Allow" to share its audio recording and voice chat data, or "No thanks" to delete it. On the first "Allow," the person chooses between the two approaches, named "Ask each time" and "Always allow" respectively.